**`stop_reason` on a batch result in PHP?**

*I want to log why Claude stopped generating for each item in my Message Batch. I typed `$entry->result->message->stop_reason` out of habit. Is that the right name for the PHP SDK?*

No, the property name is camelCase in the Claude PHP SDK. For a succeeded result, read the stop reason as `$entry->result->message->stopReason`. The path runs from the entry to its `result`, then to the `message`, then to `stopReason`.

```php
foreach ($client->messages->batches->resultsStream($batch->id) as $entry) {
    if ($entry->result->type === 'succeeded') {
        echo $entry->customID, ': ', $entry->result->message->stopReason, "\n";
    }
}
```

Keep the `'succeeded'` check in place, because an entry's type may instead be `'errored'`, `'canceled'` or `'expired'`. Printing `$entry->customID` on each log line identifies the request, as entries come back in any order.